**`mcp__Claude_Browser__preview_start` and `mcp__terminal`**

These two names cover the development server for the Browser pane and the Terminal pane's tools in Claude Desktop on 3P. Claude Desktop runs these tools itself, so on macOS they operate outside the corporate launcher (the organization's program that starts Claude Code) and outside the launcher's sandbox. Adding both names to `disabledBuiltinTools` turns them off. They are only some of the tools that Claude Desktop runs outside the launcher.